**How to prepare a machine for the Zoom Video SDK for Linux**

These steps follow the prerequisites in the `video-sdk/linux` skill of the partner-built Zoom plugin, published in the GitHub repository anthropics/knowledge-work-plugins.

**1. Check the system.** The skill asks for Ubuntu 20.04+, Debian 11+ or a compatible operating system. The architecture can be x64, which is recommended, or ARM64. The compiler should be GCC 9+ or Clang 10+, and CMake must be version 3.14 or later. Qt5 ships bundled with the SDK, so do not install system Qt5.

**2. Install the packages.** One apt command brings in the build tools, the XCB libraries and the remaining dependencies:

```bash
sudo apt update
sudo apt install -y build-essential gcc cmake libglib2.0-dev liblzma-dev \
    libxcb-image0 libxcb-keysyms1 libxcb-xfixes0 libxcb-xkb1 libxcb-shape0 \
    libxcb-shm0 libxcb-randr0 libxcb-xtest0 libgbm1 libxtst6 libgl1 libnss3 \
    libasound2 libpulse0
```

**3. Add PulseAudio on headless Linux.** A headless machine is one that runs without a display, and for it the skill adds a separate package:

```bash
sudo apt install -y pulseaudio
```

**4. Write the PulseAudio configuration.** The skill labels this step critical for audio. The file `~/.config/zoomus.conf` must contain a `[General]` line followed by `system.audio.type=default`:

```bash
mkdir -p ~/.config
echo "[General]" > ~/.config/zoomus.conf
echo "system.audio.type=default" >> ~/.config/zoomus.conf
```

The first `echo` uses `>` and so starts the file afresh, while the second uses `>>` and appends to it.

**5. Create the log directory.** The setup ends by making `~/.zoom/logs`:

```bash
mkdir -p ~/.zoom/logs
```